Checkpoints of the Access Transparency transparency log (beta) are signed commitments to the log's contents, and a new one is published each time the log grows. They determine when an inclusion proof, the evidence that one event sits at its position in the log, can be fetched from the Compliance API. The proof for a newly served event exists only after a checkpoint covering its position is out, which normally happens very shortly after the event appears. Earlier requests get `404`, so wait briefly and try again.